Satellite-imagery cataloging involves long loops, and a developer sees Claude's Python get cut off while it calls her tile-metadata tool hundreds of times from the sandbox. She considers adding a time warning to her own prompt.

The code execution tool on Claude Platform has a version that carries this warning. In programmatic tool calling, where sandboxed code calls the request's other tools, each Python cell has a 90-second wall-clock limit. `code_execution_20260521` runs on the same runtime as `code_execution_20260120`; what changes is the tool description, which tells Claude about the limit so it can budget long-running cells. In the Python SDK:

```python
tools=[{"type": "code_execution_20260521", "name": "code_execution"}]
```

The switch informs Claude of the limit without lifting it, and no `anthropic-beta` header is needed. On Claude Haiku 4.5, programmatic tool calling isn't available, and this version behaves like `code_execution_20250825`.